Evaluating job candidates consistently and fairly is the purpose behind one of the skills in Anthropic's human-resources plugin. That skill has Claude build structured interview plans, with questions based on competencies and scorecards for rating the candidates. Its name is interview-prep, and it is published in the GitHub repository anthropics/knowledge-work-plugins.